**Markifact's AI Search Visibility plugin for Claude works with both Microsoft Clarity and Search Console, correct?**

Correct, and Markifact's listing in the Claude marketplace assigns a different job to each. With Microsoft Clarity, Markifact says its AI Search Visibility MCP tracks AI citations and AI crawlers. From Search Console, it reports AI Overviews and AI Mode clicks. So citation and crawler tracking is tied to Clarity, while the reporting on AI Overviews and AI Mode clicks is tied to Search Console. The plugin, listed as AI Search Visibility by Markifact, pairs these two functions with a third one in the same listing: checking how ChatGPT, Gemini, Perplexity, Claude and Google AI Mode answer about your brand.